**Q: The rank fusion example in Building with the Claude API adds 1 to every rank, so I assumed that constant is always 1. Is that the standard value?**

It isn't. In reciprocal rank fusion (RRF), a method for merging ranked lists from several search indexes, the formula is `RRF_score(d) = Σ(1 / (k + rank_i(d)))`, and the constant `k` is often set to 60. The Claude Academy course Building with the Claude API uses `k` = 1 in its worked example for clearer results: a chunk ranked first and second scores 1/(1+1) + 1/(1+2) = 0.833.

The course's Python `Retriever` class uses the common value as its default. Its search method names the RRF constant `k_rrf` and sets it to 60:

```python
def search(self, query_text: str, k: int = 1, k_rrf: int = 60):
```